**DocumentMCP: the example document management server**

`DocumentMCP` is the example Model Context Protocol (MCP) server in the Claude Academy course "Introduction to Model Context Protocol", written in Python. It keeps all documents in memory in a dictionary: each key is a document ID and each value is that document's content. The server exposes two tools, `read_doc_contents` to read a document and `edit_document` to edit one. Two of the dictionary's entries:

```python
docs = {
    "deposition.md": "This deposition covers the testimony of Angela Smith, P.E.",
    "report.pdf": "The report details the state of a 20m condenser tower."
}
```